**I passed `anthropic.claude-opus-5` to Bedrock and got a 400 about on-demand throughput. The ID is spelled right. What's wrong?**

You sent the base model ID with no prefix. In most AWS regions, Amazon Bedrock's `bedrock-runtime` endpoint fails such a request with an HTTP 400 error like this:

```text
Invocation of model ID anthropic.claude-opus-5 with on-demand throughput isn’t supported. Retry your request with the ID or ARN of an inference profile that contains this model.
```

Pass an inference profile ID, which is a routing prefix, a period and the base ID. For Claude Opus 5, `global.anthropic.claude-opus-5` or `us.anthropic.claude-opus-5` has the right form, and the model also takes `eu` and `au`. The inference profile's full ARN is accepted as well.